**Our professor never wrote a supervisor guide for the housing clinic. Am I right that the client-letter skill just falls back to some default teaching mode?**

Yes, it falls back to `guide`. The `client-letter` skill in the legal-clinic plugin of anthropics/claude-for-legal includes a pedagogy check, in which it reads the supervisor guide for the practice area at this path:

```
~/.claude/plugins/config/claude-for-legal/legal-clinic/guides/<practice-area>.md
```

It looks there for the `pedagogy_posture` setting, which determines how much drafting the skill does and how much is left to the student. The possible values are `guide`, `assist` and `teach`. When the guide file is missing, the skill uses `guide`. The same default applies when a guide exists but leaves the posture unset.